**Q: We're putting projections in a client piece. A colleague says the Claude for Financial Advisors checklist has disclosure wording for projections that is separate from its past-performance wording. True?**

A: Your colleague is right. The disclosures library in the SEC compliance checklist of Anthropic's Claude for Financial Advisors plugin (a snapshot of the rules as of July 2026) lists forward-looking as its own category, apart from performance. The forward-looking template is a single sentence: "Projections and forward-looking statements are hypothetical in nature, do not reflect actual results, and are not guarantees of future results." The checklist says to adapt its templates, this one included, to the firm's approved language.